**Design note: the Claude button in a mobile or desktop app**

When an app draws the sign-in or Linked billing button of Claude Platform OAuth (a Beta Service) without HTML, it reproduces the web button's design. The logo comes from the file `claude-logo.svg`. Mark it as hidden from screen readers, as the web version does with `aria-hidden="true"`, because the label already says what the button is.

Colors depend on the version you choose:

| Part | Light | Dark |
| --- | --- | --- |
| Background | `#FFFFFF` | `#141413` |
| Text | `#141413` | `#FAF9F5` |
| Border | `#87867F` | `#73726C` |
| Background on hover | `#F5F4ED` | `#262624` |
| Logo | `#D97757` | `#D97757` |

The logo is the one row that is identical in both columns.

The reference measurements are those of the web button at its default 14-pixel font size, on a page with a 16-pixel root font size. Its height is 40 pixels and its corners have an 8-pixel radius. Padding is 8 pixels at top and bottom and 12 pixels left and right. The border is 1 pixel wide. The logo measures 20 by 20 pixels and sits 10 pixels from the words, which use weight 500 in the system's sans-serif font.

If the app needs another size, scale these measurements together with the font size. The border and the focus outline are the exceptions and keep their sizes.